# Runbook: authentication surprises after deploying `@anthropic-ai/sdk` v1

Use these steps when a TypeScript service behaves differently after moving to SDK v1 and Claude API version `2026-10-21`.

**Step 1. Does code pass a credential?** If so, the client uses only that one and looks for no other in the environment or on disk. Python v2 follows the same rule.

**Step 2. If not, find the first match.** The order is `ANTHROPIC_API_KEY`, `ANTHROPIC_AUTH_TOKEN`, the profile named by `ANTHROPIC_PROFILE`, the workload identity federation variables, and finally the active profile on disk (named by the `active_config` file, otherwise `default`). The client logs a warning once when both of the first two variables are set. In v0 the active profile came before federation, so a host with both may now authenticate differently.

**Step 3. Is the first request throwing `AnthropicError`?** Check whether `ANTHROPIC_PROFILE` names a missing profile. Version 0 skipped such a name, and v1 does not. `loadConfig()` with no argument uses the same order and throws the same error.

**Step 4. Is a platform client throwing `AnthropicError`?** In the v1 platform SDKs, the AWS, Bedrock, and Foundry clients and `AnthropicVertex` reject credential options they don't authenticate with, matching what `AnthropicGoogleCloud` already did. Also review these:

- `apiKey: null` on an AWS or Bedrock client now clears the key, and requests are signed with AWS credentials.
- The `AnthropicBedrock` key moved from `client.authToken` to `client.apiKey`.

**Step 5. Are two keys on one request?** Look for `headers: { "X-Api-Key": otherKey }` in request options, which no longer replaces the client's key. Change it to:

```typescript
headers: { Authorization: `Bearer ${otherKey}` }
```